Section 3 of Anthropic's claude-tag-plugins Individual Contributor License Agreement v2.2 contains a termination rule for patent licenses. It applies if any entity institutes patent litigation against the Contributor or any other entity, including a cross-claim or counterclaim in a lawsuit, alleging that the Contribution or the Work (the Anthropic product contributed to) constitutes direct or contributory patent infringement. Any patent licenses granted to that entity under the agreement for that Contribution or Work then terminate as of the date the litigation is filed.